**Q: If Common Room barely has anything on a company, I figure generate-account-plan still fills out the whole template as best it can. Right?**

A: No, it asks for the opposite. When Common Room returns sparse data for an account, the plugin's `generate-account-plan` command tells Claude to write an abbreviated plan covering only the sections that have real data, and not to generate a full plan from minimal input. Stakeholder Map, Engagement Analysis, Opportunities and Risks are to be left out entirely if no data supports them. The command states its reasoning this way: "a short honest plan with gaps clearly noted is far more useful than a comprehensive-looking plan built on fabricated details."